The manager of a small engineering office knows exactly what kind of drafter he wants to hire, but all he has is a page of rough notes. Turning them into a readable job ad is the part that he keeps putting off.

With LinkedIn Hiring Pro, a Claude marketplace plugin that helps eligible LinkedIn members post one free job, Claude does that writing. The manager's part is to share or confirm seven details:

- job title
- company
- location
- workplace type
- employment type
- responsibilities
- skills

Claude then drafts a clear job description from those details. The manager does not have to write finished prose himself. He supplies the facts of the role, or confirms them, and the draft follows from what he has given.